Two files drive filing-deadline tracking in Anthropic's Corporate Counsel plugin (corporate-legal). The entity table, jurisdictions and registered agent come from the `## Entity Management` heading of `~/.claude/plugins/config/claude-for-legal/corporate-legal/CLAUDE.md`, which Claude is told to load first. The tracker that Claude reads and writes sits at `~/.claude/plugins/config/claude-for-legal/corporate-legal/entities/compliance-tracker.yaml`. Whenever an update is made, the user is supposed to see what changed, in summary, along with the next action. This sequence is laid down by the entity-compliance skill.